**How can my app check whether an MCP elicitation in an Amazon Bedrock Managed Agents session was answered, or is still pending?**

Start with the session's own event list, not a child thread's, and look for an event with the elicitation's `mcp_elicitation_id`. If you find one, it is the answer that the service applied.

Finding none does not mean the elicitation is pending. It still waits only if its id appears in `stop_reason.event_ids` of the latest status event of a thread that is not `terminated`.

This check matters because the beta Send Events endpoint (`POST /anthropic/v1/sessions/{session_id}/events`) gives no proof in its status code: the service applies only the first answer, and a 200 response does not show that yours was applied.